**Q: I've integrated plenty of REST APIs, and I was going to send one large update covering all of an extension's Zoom Phone call handling settings. That's the recommended way, isn't it?**

It isn't. The phone skill of the Zoom Plugin, a partner-built Claude plugin, recommends small updates in its reference file `call-handling-patterns.md`. Its pattern has five steps:

1. Read the current settings snapshot with `GET`.
2. Build small, typed patch payloads by subsetting, that is, per part of the settings such as `custom_hours` or `holiday`.
3. Update business, closed and holiday hours independently.
4. Validate E.164 formatting, the international number format, for external phone numbers.
5. Store the previous settings for rollback.

The snapshot in the first step comes from `GET /phone/extension/{extensionId}/call_handling/settings`.